Adaption's plugin for Claude offers several ways to change a dataset. It can augment a dataset with synthetic rows, which may be domain rows or general ones. It can translate and localize rows for other languages and countries. Datasets that are compatible can be combined, and the plugin provides export links for datasets.